While registering a vendor tool, a general counsel at a retail chain finds that it builds a face database from store camera footage. She wants to know what happens to the record once a system appears to fall under a European ban.

The `/ai-inventory` skill in the ai-governance-legal plugin of anthropics/claude-for-legal has a set response. When an AI system matches an EU AI Act Article 5 prohibited practice (facial image database scraping from the internet or CCTV is one of its summarized entries), the skill tells Claude to do three things: set the tier to `prohibited`, flag the use case as stop, and route it to the governance team's prohibited-practice workflow.

```yaml
    tier: prohibited
```

The Article 5 match is tagged `[verify against current AI Act text — Article 5]`, because the skill's list consists of summaries and not the definitive text.